An exemption from auto permission mode in the anthropics/claude-agent-sdk-typescript repository does not allow a job to choose a different mode. The repository's CLAUDE.md requires that an exempt job leave the permission mode entirely unset. This rule covers every job listed in the table named `EXEMPT_FROM_AUTO_MODE`; the exemption tables are kept in `.github/scripts/check_workflow_hardening.py`.